Stage-combat choreographers use a scripting assistant whose developer let the API pick a substitute model for refused prompts. Certain prompts still come back declined. The setting in use is:

```json
{ "fallbacks": "default" }
```

This is server-side fallback, a beta (header `server-side-fallback-2026-07-01`) on the Claude API and on Claude Models on Google Cloud (Anthropic managed). With `"default"`, the refusal's category might have no recommended model that this developer can access. Naming models is the next thing to try, provided the requested model has permitted fallback models:

```json
{ "fallbacks": [{ "model": "<a permitted fallback model>" }] }
```

The developer should also read `stop_details` and check the category. Some refusal categories are excluded, and server-side fallback never retries those, whichever models the list names.